A consumer clinic student is checking the write-up for a client who has been sued over a debt and must answer the complaint. She wonders how that deadline should be categorized and what other categories exist.

The `/legal-clinic:client-intake` skill in Anthropic's claude-for-legal legal-clinic plugin hands deadlines to the plugin's deadlines skill through a copyable `/legal-clinic:deadlines --add` block. Its `type` field takes one of eight values:

```
type=[response|hearing|statute-of-limitations|discovery|cure-period|filing-window|notice|other]
```

Spelled out, the choices are response, hearing, statute-of-limitations, discovery, cure-period, filing-window, notice, and other. Her client's answer to the complaint fits `type=response`. A court appearance listed on a summons would fit `type=hearing`, and `other` is available for a deadline outside the seven named kinds. Claude pre-populates the field from the intake, along with the rest of the block.